Before a Java program can open a stream to Claude, it needs an object that describes the request. The sample below names the model `claude-opus-5-6`, allows 64000 tokens and adds one user message, "Write a haiku".

```java
MessageCreateParams params = MessageCreateParams.builder()
    .model("claude-opus-5-6")
    .maxTokens(64000L)
    .addUserMessage("Write a haiku")
    .build();

try (StreamResponse<RawMessageStreamEvent> streamResponse = client.messages().createStreaming(params)) {
    // read streamResponse.stream()
}
```

In the Anthropic Java SDK that object's class is `MessageCreateParams`, and `createStreaming` is the method that receives it.